An analyst at a family office remembers seeing a certain brokerage named by Anthropic as a firm that had no permission to deal in its shares. Checking again months later, he finds the name gone, and he drafts a note saying that the brokerage's Anthropic vehicle now appears to be cleared.

That note would be wrong. Anthropic periodically updates its list of firms not authorized to buy or sell Anthropic shares, based on current information, but removing a firm does not mean that Anthropic recognizes or approves any related investment vehicle. Anthropic does not recognize unapproved transfers or interests held through special purpose vehicles (SPVs), whatever the list shows. The analyst should drop the "cleared" conclusion and continue to validate the purported Anthropic investment independently.